**Pinned my STS client to `us-east-1` and it still doesn't know `GetWebIdentityToken`**

*This is for Claude API Workload Identity Federation, in a container image we haven't rebuilt in ages. What's left to try?*

Look at the AWS SDK version in that image. When an STS client reports that the `GetWebIdentityToken` operation does not exist, there are two checks to make. The first is the region: the API is offered only on regional STS endpoints, so the client has to be pinned to one, as in `boto3.client("sts", region_name="us-east-1")`. You've done that. The second is confirming that the AWS SDK version you run includes the API. If the version in your image lacks it, switch to one that has it.